Some prior authorization requests are unclear or uncertain enough that no determination can be made. Under its default Lenient Mode, Anthropic's Prior Authorization Review Skill neither approves nor denies such a case. Its rules treat holding the request as the default safe choice, so the draft recommendation passed to the payer's human reviewers is PENDING. That rule is written in the skill's Prior Authorization Decision Rubric, `references/rubric.md`, in the anthropics/healthcare repository on GitHub.